The `start` skill in Anthropic's bio-research plugin ends with Step 5, "Ask How to Help." Claude is told to ask what the researcher is working on today and to suggest five starting points:

1. Literature review
2. Analyzing sequencing data, such as single-cell QC or an RNA-seq pipeline
3. Drug discovery, such as compounds targeting a protein or targets for a disease
4. Data standardization to Allotrope format
5. Research strategy, such as evaluating a new project idea

The skill then has Claude wait for the response and guide the user to the appropriate tools and skills.